To make Claude Code able to convert raw laboratory instrument files into Allotrope Simple Model (ASM) JSON or flattened 2D CSVs, arrange this layout on your own computer:

```
~/.claude/skills/
  instrument-data-to-allotrope/
    SKILL.md
```

You get there by creating the new folder under `~/.claude/skills/` and unzipping the downloaded ZIP into it, with `SKILL.md` directly inside that folder. The ZIP is the one for the Instrument Data to Allotrope skill.